**Q: My instinct is to have our reviewers and business leads help define the acceptance criteria for an agent-driven modernization from the start, not just see the results. Is that the recommended approach?**

Yes. Anthropic's forward deployed engineers give this advice in "How to prepare for AI-driven code modernization projects" (September 2026). They call the acceptance criteria the certificate, and they say: "Write the certificate with the people who will review and promote changes into production." They also advise bringing in the developers, user groups, and business leads who depend on the codebase while the certificate and the agentic workflow are still being designed. Two reasons are given. Those people's expertise shapes what the certificate measures, and being involved early is what earns their buy-in when changes eventually reach review.